Mei is adding an embedded phone to a veterinary clinic's scheduling page. Her first draft sends the setup message on the line right after it looks up the frame, and she wonders whether that is too early.

The operational notes of the Smart Embed postMessage bridge example, part of the partner-built Zoom plugin's phone skill in the anthropics/knowledge-work-plugins repository, address the timing directly: "Call APIs only after iframe readiness callback." The reason is that Zoom Phone Smart Embed's event and control flow runs on `window.postMessage`, and the example states that reliability depends on strict initialization order as well as origin validation.

For Mei, this means holding her commands until the readiness callback has fired. Only then does her page post to the `#zoom-embeddable-phone-iframe` element, whether the message is `zp-init-config` to initialize the phone or `zp-make-call` to place a call.